A backend developer is writing code that sorts the events returned from his company's Anthropic account. He planned one branch for each kind of event, and before starting he wants to know how many kinds there could be.

The count comes from the response type in Anthropic's Compliance API. The endpoint `GET /v1/compliance/activities` lists compliance activities for the authenticated tenant, and its `ActivityListResponse` type is a union, meaning a value that takes one of several listed forms:

```
ActivityListResponse = AbuseDecisionReceived or AccountDeleted or AccountMigrationCompleted or 711 more
```

Three types are named in that line: `AbuseDecisionReceived`, `AccountDeleted` and `AccountMigrationCompleted`. Adding the 711 others gives 714 activity types in total. His original plan would therefore need 714 branches to cover the whole union, so he writes branches for the types his project uses and one general branch for the rest.